**Claude Code as a security reviewer**

Claude Code can itself serve as a security reviewer, according to Anthropic's guide "Scaling agentic coding across your organization". One use is multi-layered security analysis, in which it is configured for static analysis of common vulnerabilities, architectural review of security patterns, and compliance checking against internal policies. Another is context-aware vulnerability detection, in which the team trains Claude Code to understand its specific technology stack and security requirements. The guide notes that a Node.js application has different security considerations than a Python Flask app or a Go microservice.